**"Unshare" for chat artifacts on Team and Enterprise plans**

"Unshare" stops sharing a legacy Claude chat artifact on Team and Enterprise plans, the kind shared with "Share & copy link." It takes two clicks:

1. Click "Share" in the upper right corner of the artifact.
2. In the Artifact shared modal, click "Unshare."

Only the creator of a legacy artifact can unshare it, and the artifact can't be transferred to someone else.